The enablement lead at a software company worries that on launch day staff will open Claude Cowork, face a blank box, and each invent their own method for routine reports. Her current plan is a shared document of prompts to copy and paste.

Plugins suit this better. In Claude Cowork, Claude's feature for delegating multi-step work, plugins provide repeatable workflows and are how an organization curates the experience. A private plugin marketplace that has been seeded, meaning stocked in advance, gives users high-value workflows from day one instead of leaving them to start from scratch.

Before an Enterprise launch, she and the admin should seed the private plugin marketplace if applicable, configure distribution policies, and pre-approve plugins. The article "Manage Claude Cowork plugins for your organization" covers the details.